**Experiment plan: re-deriving effort settings after Claude Fable 5.1**

**Question.** Which effort level should our repository-refactoring agent use on Claude Fable 5.2? Effort (`output_config.effort` in the Messages API) controls how many tokens Claude spends on a response.

**Why a new experiment.** Levels tuned on Claude Fable 5.1 should not be carried into Claude Fable 5.2 or Claude Mythos 5.2. The recommended practice is an effort sweep, meaning the same evals run at several levels. Other families need retesting too: a given level on Claude Opus 5.6 doesn't produce the amount of thinking it did on Claude Opus 5.5.

**Variable.** Claude Fable 5.2 is built for demanding reasoning and long-horizon agentic work, and offers all five levels. Its adaptive thinking is always on, so effort is the main control over thinking depth, latency and cost. Claude Opus 5.6 shares the five levels and the always-on thinking, though it defaults to `medium`.

**Baseline.** `high`, which is both the API default and the recommended starting point for Claude Fable 5.2. Most of the capability gain has arrived by this level.

**Arms and decision rules.**

1. `medium` and `low`: adopt if eval quality holds against the baseline.
2. `xhigh`: adopt only for our hardest long-running coding tasks, and only with a measured gain. Gains above `high` are uneven and depend on the task.
3. `max`: run to measure the model's ceiling. At this level Claude Fable 5.2 pursues capability without regard to token cost, and it is slower and more expensive than `xhigh`, often for a small gain. Production use is limited to rare tasks where time and tokens don't matter.

**Reuse.** The same rules hold for Claude Mythos 5.2.